**I'd like to test interrupts in Claude Managed Agents end to end. Is there a worked pattern for when to fire one and how to check it took effect?**

The TypeScript reference example `interrupt.ts` follows three steps. It sends `user.interrupt` the moment a `span.model_request_start` event arrives, drains the stream until the session is idle, and then verifies the outcome with `sessions.retrieve()`. The first two steps have this shape:

```ts
let sent = false
for await (const event of stream) {
  if (!sent && event.type === 'span.model_request_start') {
    sent = true
    await client.beta.sessions.events.send(session.id, {
      events: [{ type: 'user.interrupt' }],
    })
  }
  if (event.type === 'session.status_terminated') break
  if (event.type === 'session.status_idle' && event.stop_reason.type !== 'requires_action') break
}
```

The drain matters because the session stops only at a safe boundary. Call `sessions.retrieve()` after the loop exits.